An OpenTelemetry Collector `attributes` processor can remove prompt text from Claude Code's `user_prompt` events. With `OTEL_LOG_USER_PROMPTS=1`, those events hold the text in both `prompt` and `prompt_text`, so the processor deletes both keys:

```yaml
processors:
  attributes/drop-prompt-text:
    actions:
      - key: prompt
        action: delete
      - key: prompt_text
        action: delete
```

The deletion happens only in the pipelines that list `attributes/drop-prompt-text`.